**Q: A colleague told me the RAG part of the Claude Vertex AI course is only about embeddings. True?**

No, embeddings are one lesson among several. The "Retrieval Augmented Generation" (RAG) module of the Claude Academy course "Claude with Google Cloud's Vertex AI" begins with an introduction, then covers text chunking strategies and text embeddings. It continues with the full RAG flow and a separate lesson on implementing that flow. Four more lessons follow: BM25 lexical search, a multi-index RAG pipeline, reranking results and contextual retrieval. The module finishes with a quiz on Retrieval Augmented Generation.